Whatever a developer writes in a Python tool's docstring reaches Claude's context window word for word, which is why Anthropic's `build-mcp-server` skill says such text should be brief and focused on the action, like `"""Fetch a single item by its ID."""`. The docstring serves as the MCP tool description, and the function's type hints, for example `def get_item(id: str) -> dict:`, are the basis for the JSON schema. The framework that performs both conversions is FastMCP.